**I'm writing error handling for the member sign-out call. How do I tell refusals apart when the status is just 400 or 403?**

Use `error.details.error_code` in the response body. A request refused by the Claude API's Sign Out User endpoint (`POST /v1/organizations/users/{user_id}/sign_out`, in beta for Claude Enterprise organizations) returns a `400` or `403` error that says why. The endpoint's codes are:

- `400`: `cannot_sign_out_primary_owner`, `cannot_sign_out_self`, `organization_not_enrolled_in_beta`
- `403`: `cannot_sign_out_managed_member`, `cannot_sign_out_membership_admin`, `cannot_sign_out_owner`, `cannot_sign_out_privileged_member`, `sandbox_egress_restricted`

Your handler should also allow for the general HTTP errors that any method can return. A `503` calls for different handling: send the request again to finish the sign-out.